**Runbook entry: retries for a long-lived async tools loop**

*Symptom.* An agent loop on the Claude Messages API exits during a short API overload while one of its tool calls is still running.

*Background.* With async tools, the application answers a slow call with `status: "running"` and sends the final `tool_result` minutes later, so the loop has to survive until then. The Python SDK retries 2 times by default, which a brief overload can use up.

*Remedy.* Create the client with 10 retries.

| SDK | Client |
| --- | --- |
| Python | `anthropic.Anthropic(max_retries=10)` |
| Ruby | `Anthropic::Client.new(max_retries: 10)` |
| TypeScript | `new Anthropic({ maxRetries: 10 })` |
| PHP | `new Client(requestOptions: ['maxRetries' => 10])` |
| C# | `AnthropicClient client = new() { MaxRetries = 10 };` |
| Go | `anthropic.NewClient(option.WithMaxRetries(10))` |
| Java | `AnthropicOkHttpClient.builder().fromEnv().maxRetries(10).build()` |
| Rust | `anthropic::ClientBuilder::from_env().max_retries(10).build()?` |

*If the loop also adopts a beta feature.* Server-side `fallbacks` is one example. Such a feature needs `client.beta.messages.create` and its own beta header, although async tools themselves need neither. In Python the line that builds the client with 10 retries stays as it is, since the edits are limited to the `create` call and the type names:

```python
import anthropic
from anthropic.types.beta import (
    BetaContentBlock,
    BetaMessageParam,
    BetaToolResultBlockParam,
    BetaToolUnionParam,
)

client = anthropic.Anthropic(max_retries=10)
```

Those beta types include `status` and the wait tool (the `wait_20261101` entry in `tools` that lets Claude pause for a result), so the waiting and result-handling logic needs no rewrite.